**What's the safe order of operations for replacing an in-use range on the Claude IP allowlist?**

With the Admin API's IP allowlist endpoints (beta, `admin-ip-allowlist-2026-10-22`), leave the old and new ranges listed together until the move is finished:

1. Write a list that contains the new range as well as the old one.
2. Allow about 15 minutes, then verify that the apps and traffic being moved work from the new range.
3. Switch the traffic over.
4. Drop the old range, sending that request from an address that will remain listed.

Step 2 needs a test with the real apps. The allowlist endpoints themselves pick up a change within seconds, well ahead of other traffic, so a successful call to `/v1/organizations/ip_allowlist` proves nothing about the rest.